A rubric is a written set of rules for what counts as correct and what counts as incorrect. In an eval, a test that scores model answers on realistic inputs, the rubric is what you give to an LLM judge, the second model that checks each free-text answer. Claude Academy's guidance on evals is that the rubric should be detailed and clear. Its role matches that of the grading guide a teacher hands to a teaching assistant who marks essay questions.